**Two TRES Finance mutations compared: `deleteSpecIdRules` and `setFullCostBasisInventoryConfiguration`**

The tres-cost-basis skill in the TRES Finance plugin for Claude Code documents two GraphQL mutations that both take a `subTransactionId` and both return `success`, but that serve different purposes.

```graphql
mutation DeleteSpecIdRules($subTransactionId: ID!) {
  deleteSpecIdRules(subTransactionId: $subTransactionId) {
    success
  }
}
```

```graphql
mutation SetFullCostBasisInventoryConfiguration(
  $subTransactionId: ID,
  $enableFullInventory: Boolean
) {
  setFullCostBasisInventoryConfiguration(
    subTransactionId: $subTransactionId,
    enableFullInventory: $enableFullInventory
  ) {
    success
  }
}
```

| | `deleteSpecIdRules` | `setFullCostBasisInventoryConfiguration` |
|---|---|---|
| Purpose | Removes spec-ID rules | Toggles full inventory saving |
| `subTransactionId` type | `ID!` (required) | `ID` |
| Other argument | None | `enableFullInventory: Boolean` |
| Returns | `success` | `success` |

The first concerns lot choice. Spec-ID rules specify which acquisition lot is used for a disposal, overriding the default strategy, and this mutation removes them.

The second concerns storage. According to the skill, TRES trims old inventory lots by default to save space, and the toggle is meant for specific transactions where a user needs to see the complete inventory queue. The skill notes that calling it also deletes the existing cost basis records for the affected asset and triggers a recalculation without a separate request.

A general rule in the skill covers failed mutations. An error mentioning a "locked period" means the timestamp falls within a locked accounting period, and Claude is told to explain this to the user and note that unlocking the period first may be necessary.